Where a Claude plugin comes from decides how you add it. If it is already listed in claude.ai or the Claude desktop app, open its entry to review the contents and select Add. If it lives in a Git repository of plugins, called a marketplace, choose Add > Add marketplace. If you hold it as a file, choose Add > Upload plugin. All three options are on the plugins page at claude.ai/customize/plugins. Marketplace URLs and uploaded files fall outside the checks Anthropic runs on its directory, so they need to come from someone you trust.